**Collecting citations from a streamed Claude response**

During streaming from the Messages API, document citations reach the client one at a time. A client that rebuilds the response keeps a `citations` list on the `text` content block currently being streamed and appends each new citation as it arrives. To find them, the client watches `content_block_delta` events and inspects the type of the delta inside. The type that signals one new citation is `citations_delta`.